**Q: What does Claude see about a skill before deciding to use it?**

The name and the description, according to the skill-creator skill in Anthropic's claude-plugins-official repository. Skills appear in a list called `available_skills`, where each one is shown with its name and description, and Claude decides whether to consult a skill based on that description. The description is a field in the frontmatter of the skill's SKILL.md file. The skill-creator skill explains this mechanism because understanding it helps in designing better eval queries, the test prompts used to check whether a skill triggers.